The "spread vs cluster" pattern of the math-olympiad skill (math-olympiad plugin, anthropics/claude-plugins-official) proposes a concrete arrangement to try in problems with a one-per-row/one-per-column constraint. First, partition into √n groups. Next, assign each group to a residue class mod √n. Finally, place the elements within each group in reverse order. The stated effect is that any contiguous block of √n rows or columns has its forbidden positions spread across all residue classes.